Priya manages Slack for a logistics firm. An operations lead has asked her to approve an app install so that his team can work with Claude in their channels. She holds the request for two days, assuming she first needs her own login with Anthropic and a seat to configure things.

She can approve it now. A Slack admin who approves the Claude app install for Claude Tag does not need a Claude account. Her part concerns what the app can do in the Slack workspace. After the install, she sends `connect` on its own in a direct message with Claude and gives the returned code, which expires after 15 minutes, to the operations lead. The rest of the Claude Tag setup happens on his side, in the Claude console.